A team that wants to supply only the required resources for Enterprise Frontier Safeguards (beta) on Claude Platform on AWS needs to bring one thing, its own storage bucket. Encryption works without a key from the team, because an Anthropic-managed key covers any workspace lacking a customer-managed one. To add the bucket, and a key if one is wanted, open the Claude Console, go to Data retention, and choose **Organization** at the top.